Opus, Sonnet and Haiku models account for thirteen of the model IDs supported for permission policies in Claude Managed Agents (beta), the settings that control which tool calls can run.

- Opus: `claude-opus-5-6`, `claude-opus-5-5`, `claude-opus-5`, `claude-opus-4-8`, `claude-opus-4-7`, `claude-opus-4-6`, `claude-opus-4-5-20251101`
- Sonnet: `claude-sonnet-5-6`, `claude-sonnet-5-5`, `claude-sonnet-5`, `claude-sonnet-4-6`
- Haiku: `claude-haiku-5-5`, `claude-haiku-4-5-20251001`

Several Fable and Mythos models are supported as well.